One nightly job at a laundromat franchise differs from all the other Claude calls in two ways. It needs a different value for a header that the shared client already sets, and it needs an extra JSON field that the params struct doesn't define. The developer wonders whether two changes mean two separate mechanisms.

A single call in the Anthropic Go SDK accepts several request options as trailing arguments. `option.WithHeader` on the request overrides the client's value for the same header name. `option.WithJSONSet` adds an undocumented field to the request body, located by a path in sjson syntax, where dots mark nesting.

```go
client := anthropic.NewClient(
	option.WithHeader("X-Some-Header", "custom_header_info"),
)

message, err := client.Messages.New(ctx, params,
	option.WithHeader("X-Some-Header", "some_other_custom_header_info"),
	option.WithJSONSet("some.json.path", map[string]string{"my": "object"}),
)
```

In this code, `ctx` is a context, `params` is an `anthropic.MessageNewParams` value, and the header name and path are placeholders.